# Sample pull request description: add Claude API user profiles

**What this change does.** It creates a user profile for each end customer and prepares our request code to send that profile's `uprof_` ID, so that Anthropic can attribute Claude API traffic to the right customer.

**How the code was produced.** I didn't write it by hand. With the organization and credentials in place, I ran `claude update`, opened Claude Code in this repository because it builds our requests, and ran a subcommand of the bundled Claude API skill:

```text
/claude-api user-profiles
```

The subcommand proposed a plan and edited files only after I approved it. It also asked permission before sending test requests to the API. The new code still needs an engineer's review, which is the purpose of this pull request.

**Please check in review:**

- Each user profile is created before the first request that carries its ID. We do this at onboarding.
- Customers of our product get `application`, the default that applies when `access_type` is omitted.
- Companies that buy API access through our gateway get `access_type` set to `passthrough`. That value isn't the default, so it must appear in the create call, as in this Python SDK example:

```python
import anthropic

client = anthropic.Anthropic()

profile = client.user_profiles.create(
    access_type="passthrough",
    external_user_details={"reference_id": "gw-2207"},
)
```

**Merging doesn't start attribution.** Code from this subcommand sends no IDs until someone turns on the setting named in the subcommand's final report. After we turn it on, we confirm that every request made for an end customer carries that customer's ID.